Keep-alive timeouts can undo the benefit of warming a 5-minute prompt cache with `max_tokens: 0` requests. In Anthropic's Claude Fable 5.2 test, the client waited 30 seconds for each keep-alive and did not retry. It gave up on 3 of 886, all in sessions with 45-minute pauses. Each time the cache expired, and the following keep-alive had to write the prefix again. Counting the two affected sessions, the keep-alive mean for 45-minute pauses was $0.73 USD per session, $0.20 USD above the 1-hour cache.